**Blocking a tool call from an endpoint**

An endpoint that wants Claude Code to block a tool call or deny a permission answers with a success status, any 2xx, and puts the appropriate decision fields in a JSON body. An exit code or stdout plays no part, because the status code and response body take over those roles. This is how HTTP hooks signal results, in contrast to command hooks.